Update Google-Managed Project Data Controls is one of the Claude API's beta Organization endpoints. It turns a data control on or off for a Google Cloud project, or changes the encryption key or storage bucket set for a region. The project is identified by `project_number` in the path. The update is partial: any control or region that the request does not mention keeps its current setting.

```
POST /v1/organizations/providers/google/projects/{project_number}/data_controls
```